**Q: New to the Compliance API. What does a request for an organization's effective settings look like, and what comes back?**

Send a GET with your Compliance Access Key (scope `read:compliance_org_data`) and a linked organization's UUID in the path. With cURL:

```bash
curl --fail-with-body -sS \
  "https://api.anthropic.com/v1/compliance/organizations/91012d09-e48b-438e-a489-1bebfd8fa6f9/settings" \
  -H "x-api-key: $ANTHROPIC_COMPLIANCE_ACCESS_KEY" \
  -H "anthropic-version: 2026-10-21"
```

The JSON response has four top-level fields. `type` is `"effective_organization_settings"`, and `organization_id` identifies the organization you queried. `settings` is an array of typed rows holding the enforced values, while `api_keys` is an array describing Compliance Access Keys.